Should this agent ever send money? The answer decides both the tools and the system prompt of a Claude agent. If it is no, the agent's only payment-related tool should queue or request payments for human release, with nothing available that moves funds. If it is yes, every payment call goes through a person's approval, and two sentences are dropped from the prompt text: those beginning `Never initiate` and `Prepare the payment request`. Both sentences belong to Anthropic's "Payments, account numbers, and financial records" block.